**Q: I haven't touched the design features in a while. I assume I still start with `/design-login` in Claude Code before running `/design-sync`?**

No, that command is gone. Standalone Claude Design has closed, and Claude Code 2.1.349 removed three commands for that reason:

```
/design-login
/design consent
/design revoke
```

The `/design-sync` command stayed, but the same release narrowed what it does, again because standalone Claude Design had closed. It now publishes only to Design System artifacts.